**File first, question second**

Answers about an image or a PDF tend to be better when Claude receives the file before the question. For a developer using the Claude API, this translates into a rule for arranging a message's content blocks: place the image or document block first and the text block after it. A question about a sales chart, for instance, follows the image block that holds the chart, and a question about a contract follows the document block that holds the PDF.